`membership_admin` is the Claude Enterprise role for a member who can manage the organization's members. It is one of three administrative roles, alongside `owner` (an organization owner) and `primary_owner` (of which exactly one exists). All three are assigned in claude.ai organization settings. The Admin API can read these roles, but it cannot modify or remove a member who holds any of them.